An agent update that gives the `multiagent` block the `multiagent_20261001` type in Claude Managed Agents (beta) has no effect on sessions that already exist. The `multiagent` block configures how the agent works with subagents, workflows and an advisor model. For the new block to be used, a session has to be created after the update has been made.